The Message Batches API changes both price and output length for Claude Opus 4.7. Input and output tokens are discounted by 50% from the base rates of $5 and $25 per million tokens. The max output can rise from the 128K tokens of the synchronous Messages API to 300K tokens. That higher limit is in beta and requires this beta header:

```
output-300k-2026-03-24
```